Carrying an advisor model's guidance from one request to the next involves no editing or decrypting in your application. With the Claude API's beta advisor tool, you put the complete assistant content into the message history verbatim, and that rule is the same for every advisor model. When the advice is encrypted, as it is from `claude-opus-5-6`, the server decrypts it during the following request and renders it into the executor model's prompt. The block to preserve is `advisor_tool_result`, and its encrypted variant is `advisor_redacted_result`.